Git 2.31 is the oldest git version that one Claude Code command accepts after a change in Claude Code 2.1.283. The requirement applies when git is installed. If the installed git is older than 2.31, Claude Code refuses the run and shows a message that names the version. The command affected is:

```
claude plugin eval
```